**Is blocking the metadata server only a Google Cloud concern?**

*I saw warnings about Google Cloud projects and IAM roles for self-hosted Claude Managed Agents. We're on Claude Platform on AWS, so I assumed tool placement was flexible for us.*

The placement rule covers every cloud platform, AWS included. When you self-host sandboxes for Managed Agents (beta), execute tool calls somewhere that can reach neither the worker's cloud credentials nor the cloud metadata server. On a cloud platform, those credentials are how the worker authenticates, replacing the environment service key (`ANTHROPIC_ENVIRONMENT_KEY`), and tools run with whatever permissions your process has. What is specific to Claude Models on Google Cloud (Anthropic managed) is a further rule: use a separate project for each untrusted workload, because the worker's IAM role spans all workspaces in a project.